**When the manual is too long to send whole**

Kenji wants Claude to describe where each passage of a huge equipment manual belongs before he indexes it for search. His plan was to send the entire manual with every passage, but the manual is larger than Claude's context window can hold. He's about to give up on the idea.

He doesn't need to. Contextual retrieval, the technique of having Claude write a short situating snippet for each chunk in a RAG (retrieval-augmented generation) pipeline, also works with a reduced set of context. In place of the whole document, Kenji supplies two things:

- a few chunks from the start of the document, which often hold summaries or abstracts
- the chunks that come immediately before the one being contextualized

He puts this selection where the full document would have gone in the prompt.